Kenji edits a trade magazine whose house style writes "per cent" as two words. He corrected Claude about it in a direct message last week, and Claude saved the correction. His reporters still get drafts with "percent" when they ask Claude in the newsroom channel.

The cause is where the correction was saved. In Claude Tag, a correction saved in a DM stays with the person who gave it. A correction Claude saves in a public channel goes to that channel's notes, which is where Claude keeps what it learns there. Claude draws on those notes to improve its later replies for everyone in the channel.

Kenji should give the style correction in the public newsroom channel. Once Claude saves it to the channel's notes, it informs replies to every reporter who asks in that channel.